Section 9.2 of FDA-Clinical-Protocol-Template.md, in the clinical-trial-protocol skill of the anthropics/healthcare repository, asks investigators to present calculations from a suitable range of assumptions to gauge how robust the proposed sample size is. It also asks for a discussion of whether that sample size gives sufficient power for secondary endpoints or exploratory analyses, for example subgroup analyses or moderator analyses that involve an interaction term.